A board-game publisher wants a rules assistant whose instructions include a 60,000-character rulebook summary. The developer tried to squeeze the text into the short blurb that describes the assistant, and it does not fit.

Claude Managed Agents (beta) gives each text field of the CreateAgent request its own ceiling. `description` is optional and stops at 2048 characters, so it suits a brief note. The system prompt, `system`, is also optional and accepts up to 100,000 characters, which is room enough for the rulebook summary. Only two fields are mandatory: `name`, a string of 1 to 256 characters, and `model`.

```json
{
  "name": "Rules referee",
  "model": "claude-opus-5-6",
  "description": "Answers rules questions for our strategy games",
  "system": "You settle rules disputes using the summary below. ..."
}
```

Raw HTTP calls need the `anthropic-beta: managed-agents-2026-04-01` header; the SDK sets it for `client.beta.agents.*` calls.